# Scenario: The Day After a Design System Moves to Claude

Marta owns her studio's brand design system and has just moved it from standalone Claude Design (claude.ai/design) into Claude.

She opens it and finds the files just as she left them. Claude can use the design system immediately. The page looks sparser than she remembers, though, because a moved design system shows only its overview and files. Her interactive component gallery appears as code, since pages in a moved design system don't run.

As an editor, Marta also sees an option called "Finish setting up." It asks Claude to reorganize the files so that sections can be previewed and edited. She holds off on clicking it. The action can't be undone, and custom navigation or interactive pages like her gallery may not come back as they were. She first downloads a copy from the standalone version, and only then runs it.

Her colleague Dev asks whether the team should go on updating colors in the old copy. The original is still in the standalone version, Marta explains, but it is read-only for everyone now that it has moved. Anyone who kept editing a moved design system there has to repeat those changes in Claude, because they didn't carry over.

Dev wonders whether the organization's upcoming "Move everything" run would refresh the version in Claude. It would not. A later move doesn't update a design system that has already moved. Moves of many projects at once, "Move everything" included, skip it, and they continue to skip it even after its artifact in Claude is deleted.